An event planner reads the vendor brief her AI assistant just drafted. Most of it works, but the opening runs long and the catering section sits in the wrong place. Her hand moves toward starting a fresh request.

Anthropic's Claude Cowork Product Guide recommends iterating in place rather than starting over. Iterating in place means revising the existing draft within the same conversation. If the first draft is 80% right, the guide says, tell Claude Cowork what to change. It gives two reasons: Claude Cowork remembers the conversation, and it edits faster than it regenerates from scratch.

So the planner stays in the conversation and names the fixes. She asks for the opening to be cut to two sentences and for the catering section to move above the schedule, without explaining the whole event again.